A production scheduler keeps learning about delivery promises after sales has made them, when the machines are already booked. The quote-build skill in the Claude for Manufacturing plugin puts a check ahead of the promise. It tells Claude to compare the promised date with real shop load before committing to it, and its instruction is blunt: "Never quote a date blind."

The shop schedule and load come from a planning export, a CSV or XLSX file sent to the Microsoft 365 folder. In the skill's quick-start sequence, the date check follows the cost build-up and the margin line, and it comes before the customer quote and the internal cost-basis sheet are assembled. The scheduler's part is to have the planning export land in that folder, since it is the input that the skill lists for shop load.